**Q: I'm new to administering Claude for Government and something isn't working the way it should. How do I report it to Anthropic?**

Administrators have two routes for reporting a problem with Claude for Government. You can contact your agency's Anthropic representative, or you can use the **Support** link in the footer of the admin portal. The admin portal opens in a browser, not in the Claude Desktop app: go to your Claude for Government address followed by `/gateway`. If you also want to see the state of the service itself, status.claude.com publishes it under Claude for Government.